**Q: I've built function-calling apps before. Does the tool module in "Claude on Google Cloud" go past a single toy call, or can I skip it?**

It goes past a single call. In the Claude Academy course "Claude on Google Cloud", the module "Tool use with Claude" follows its introduction and project overview with tool functions, tool schemas, handling message blocks and sending tool results. It then covers multi-turn conversations with tools, a lesson called "Implementing multiple turns", and using multiple tools. The later lessons are "The batch tool", "Tools for structured data", "The text edit tool" and "The web search tool". A "Quiz on tool use with Claude" finishes the module.